**Q: How does Claude Tag decide whether an outbound call gets my API key attached?**

Agent Proxy, the network layer between the session sandbox and external hosts, makes that decision. In an Anthropic-hosted environment, it compares each outbound request with the rules admins have set, and one of three things happens:

1. **Rule match:** the credential is attached at the boundary, outside the sandbox, and the request proceeds.
2. **Allowlist-only match:** an allowed domain or the environment's network access setting covers the host, so the request is sent without credentials.
3. **No match:** the request is blocked and the host is unreachable.

Allowing a domain therefore doesn't give requests to it a key. GitHub API requests and git operations skip Agent Proxy and use a separate GitHub proxy.